A game studio keeps Claude's Slack settings for each project channel in a config file and syncs them nightly. The sync script has a home-made branch: it checks whether a channel is already registered, then chooses between creating it and changing it.

With the Claude Tag API, a beta for Claude Enterprise organizations only, the Set Up Slack Channel request handles both cases. When the channel is already set up, meaning that Claude Tag holds a settings record for it, the request returns the channel and applies whichever settings you send. Settings left out of the request stay as they were.

The script can send that one request for every channel in the file. One detail matters for its logs: the response is `200` for an existing channel and also `200` for a new setup, so the status can't label a channel as newly created.